"what did this paddock cost per kilo this season?" is the kind of question a user can ask Claude and have answered from live AGRI data instead of an export. The answer comes from the operational reports of AGRI, the cloud farm-management platform: salary, product consumption, phytosanitary, cash flow, paddock performance and cost per kilo. Claude runs those reports by way of the agri-mcp.tcit.cl connector from the Claude marketplace.